**Handing a refusal's token to another worker**

Passing a Claude fallback credit token (beta) from one service to another works only if the second service calls from the same place. With Amazon Bedrock or Claude Models on Google Cloud (Google managed), that means the same caller identity on the issuing platform. With Microsoft Foundry or the Claude API, it means the same organization and workspace. A token presented elsewhere has to go back to where the refusal happened, and the reasons that signal this are `wrong_organization`, `wrong_workspace` and `wrong_platform`.